**A per-session API proxy for self-hosted sandboxes**

An API proxy placed outside each sandbox stops a self-hosted Claude Managed Agents (beta) sandbox from using `api.anthropic.com` to send data out, for example with its own Developer API key and the MCP connector. The proxy forwards that session's calls to the API and nothing else. It works only when every other route to the API is blocked as well. For an example built on a spawn script, see `managed-agents/self-hosted-sandboxes/openshell`, the NVIDIA OpenShell sandbox example in the `anthropics/claude-quickstarts` repository.